A single "current phase" variable is fragile for dynamic workflow runs in Claude Managed Agents (beta). It fits today's behavior, where the declared list is complete and phases run singly, in order and at most once, but the API guarantees none of that. Sturdier code tolerates overlapping open phases, phases that start without being listed, and an empty `phases` list. It keys phases by `id`, since a `name` may repeat. When `workflow_run.phase_ended` arrives, it finds the matching start through `phase_started_id`.